**Acting only on finished parts**

Helena runs the software for a regional newspaper's drafting desk. She wants to store each part of Claude's reply once that part is complete and mark the draft ready when the whole reply is in. Waiting for a pause in the output has proved unreliable.

A `MessageStream` in the Anthropic TypeScript SDK announces both moments. `contentBlock` fires with a `ContentBlock` when one content block, a part of the message, is done streaming; it corresponds to the `content_block_stop` SSE event. `message` fires with a `Message` when the message is done streaming, corresponding to `message_stop`. A third event, `finalMessage`, is currently equivalent to `message` but fires after it.

```ts
import Anthropic from '@anthropic-ai/sdk';

const anthropic = new Anthropic();

const stream = anthropic.messages.stream({
  model: 'claude-sonnet-5-6',
  max_tokens: 1024,
  messages: [{ role: 'user', content: 'Draft a piece on the harbour festival.' }],
});

stream.on('contentBlock', (content) => console.log('part done', content));
stream.on('message', (message) => console.log('draft ready', message));
```